**The file that holds the watched registries**

To see which skill registries a Legal Builder Hub search will cover, open `~/.claude/plugins/config/claude-for-legal/legal-builder-hub/CLAUDE.md`. That configuration file contains the watched registries list, the set of GitHub repos and marketplace-style indexes of community legal skills that get searched. Loading it is the first instruction in the `registry-browser` skill, which ships with the Legal Builder Hub plugin in Anthropic's GitHub repository anthropics/claude-for-legal.